**Shaping a subagent's tool set**

By default, a non-fork subagent in Claude Code inherits all tools available to subagents. Granting only a chosen list is done with the `tools` field in the subagent definition, though enabling `memory` adds Read, Write and Edit to that list. Taking specific tools away is the job of `disallowedTools`. If a definition names the same tool in both fields, the subagent loses that tool, because `disallowedTools` wins when the two are set together.